**Organizing Asana tasks into sections**

Projects in Asana hold sections, which the REST API returns in board/list order from `GET /projects/{project_gid}/sections`. Anthropic's asana-api skill (claude-tag-plugins repository) says a new one is made with `POST /projects/{project_gid}/sections`, given a `name` and optionally `insert_before`/`insert_after`. Reading, renaming and removing use `GET`, `PUT` and `DELETE` on `/sections/{section_gid}`. Moving a task into one takes a body like the following, where `insert_before` or `insert_after` may be added:

```
{"data": {"task": "TASK_GID"}}
```

That body goes to `POST /sections/{section_gid}/addTask`.